**I'm a paying Claude customer, so why was my promo rejected?**

*I pay for Claude already and figured loyal subscribers would be first in line for discounts. But when I tried a promotion, it said "This promotion is not available for your account." Surely that's a glitch?*

It isn't a glitch, and the assumption runs the wrong way. Being an active paid Claude subscriber is one of the reasons that error appears. Claude's coupons and promotions are generally meant for users trying out a paid plan for the first time, which rules out someone who is already on one. Canceling would not put you back in the first-time group, because having been a paid subscriber in the past is the other reason the same message shows up.